The titling-compare component of Claude for Financial Advisors sets what a household's estate plan intends against how the household's accounts are actually titled and beneficiaried. It works row by row. Its output has two parts: a comparison table and a set of categorized mismatches. The Claude Cowork plugin that includes it is for financial professional use only and is not investment, legal, or tax advice.